**After an MCP sampling call, does the server get a bare string back, or can it see the model name too?**

It gets a structured object that includes the model. For a Model Context Protocol (MCP) `sampling/createMessage` request, which a server uses to ask the client for a language model generation, the client's result contains `role`, `content`, `model` and `stopReason`:

```json
{
  "role": "assistant",
  "content": {
    "type": "text",
    "text": "The capital of France is Paris."
  },
  "model": "claude-3-sonnet-20240307",
  "stopReason": "endTurn"
}
```

In protocol version `2026-07-28`, this result is returned inside `inputResponses` on the retried request. Sampling is deprecated as of that version, so new implementations SHOULD NOT adopt it.